**How is the force flag spelled in Go?**

*`force=True` works in my Python stop script for self-hosted Managed Agents. What does a Go colleague write, and what about the other SDKs?*

Go nests the option inside a request param passed to `client.Beta.Environments.Work.Stop()`:

```go
BetaSelfHostedWorkStopRequest: anthropic.BetaSelfHostedWorkStopRequestParam{Force: anthropic.Bool(true)}
```

The other forms are shorter. C# sets `Force = true`, Java and Rust chain `.force(true)`, Python passes `force=True` as you already do, and the `ant` CLI takes `--force`. In the raw request it is `force: true`.

Each of these marks the self-hosted Claude Managed Agents work item `stopped` immediately rather than after the worker confirms. None ends an in-flight tool call earlier, because the worker still detects the stop on its next heartbeat. The stop endpoint is in beta.